Each parking lookup in a city garage finder runs twice. Inside the loop over Claude's messages, the developer calls the lookup function by hand whenever Claude asks for it, assuming nothing else will.

The beta tool runner in the Anthropic Python SDK already does that work. Every pass through `for message in runner:` sends one API request. When the response calls one of the given tools, the runner executes the tool and returns the result to the model in the next iteration. The loop body only needs to observe.

```python
@beta_tool
def count_free_spaces(garage: str) -> str:
    """Count free spaces.

    Args:
        garage: The garage name
    Returns:
        The count, as text.
    """
    return "42"


runner = client.beta.messages.tool_runner(
    max_tokens=1024,
    model="claude-opus-5-6",
    tools=[count_free_spaces],
    messages=[{"role": "user", "content": "Is there room at Elm Street?"}],
)
for message in runner:
    print(message)
```

Here `beta_tool` is imported from `anthropic`.